An on-call helper for a game studio reads server logs with one tool and recent deploys with another, then names a likely cause. The developer's loop saves only Claude's tool requests and final text, and he writes his own recap into each turn so that the investigation holds together.

Adaptive thinking replaces the recap. With `thinking={"type": "adaptive"}` in a Messages API request, Claude can reason between one or several tool calls and keep that reasoning from turn to turn. The reasoning travels in thinking blocks, and passing them back correctly is the application's job. The blocks are required when returning tool results, and they must be sent unchanged, including empty ones.

In the Python SDK, he stores the entire response content before adding tool results:

```python
messages.append({"role": "assistant", "content": response.content})
```